**Why a new Google Cloud project cannot call Claude yet**

Calls to Claude from a Google Cloud project depend on two project-level conditions on the Google managed service. At least one Claude model must be enabled, and the API for Agent Platform (formerly Vertex AI, where Google operates the Claude models) must be turned on. An admin typically handles both. The work is tied to the project, so it happens a single time per project and individual users do not repeat it.